Automatic reset of the circuit breaker in Inference hooks (Claude Enterprise) follows a fixed schedule. Starting 3 minutes after the trip, Anthropic sends your AI security server a test request in the background, at most about once per minute, with no user request involved. A valid verdict resets the breaker and enforcement resumes, whether the verdict is allow or deny. Without one, the breaker remains tripped and the checks go on. All of this runs only while your Inference hooks settings are unchanged since the trip.